An agent that audits spreadsheets for a catering company fires off dozens of tool calls between user replies. Early turns reuse earlier work nicely, but after a long burst of calls the reuse disappears.

This is one of three situations in which Claude API prompt caching needs more than one breakpoint, meaning more than one block marked with `cache_control`. When a growing conversation pushes the breakpoint 20 or more blocks past the last cache write, the prior entry falls outside the lookback window, and multiple breakpoints are called for, up to 4 per prompt.

The second situation is sections that update at different frequencies: system instructions that rarely change and RAG context that changes daily can be cached separately with two breakpoints. The third is needing explicit control over what gets cached for cost optimization. Otherwise, a single breakpoint after the static content is usually enough.